Being honest about AI's role in one's work, or weighing the consequences of sharing AI-generated output, happens outside a chat window, where a conversation study cannot see it. All behaviors tied to responsible and ethical use of AI outputs fall in this unseen group. For that reason Anthropic's AI Fluency Index, published in February 2026, measured just 11 of the framework's 24 behavioral indicators, namely those directly observable in Claude.ai conversations.